**`Access-Control-Allow-Origin` for Claude for M365 gateways**

`Access-Control-Allow-Origin` is the CORS (cross-origin resource sharing) response header that an LLM gateway must return to the Claude for M365 Office add-ins. Its value is `https://pivot.claude.ai`, the origin from which the add-in's taskpane loads, or `*`. The header belongs on every response: GET, POST, OPTIONS, and all error responses. A gateway that sets it only on the OPTIONS preflight does not meet the requirement, because each request is cross-origin and the browser silently drops any response without CORS headers.

```
Access-Control-Allow-Origin: https://pivot.claude.ai
```